A developer of a Claude-powered paint-color matcher is starting eval tuning from scratch and has two cosmetic wishes. She wants the working folder under `experiments/`, and she wants `results.jsonl` to be called `scores.jsonl`.

In the default layout for eval hill-climbing, the loop that changes an app and reruns its eval round after round, only the first wish is safe. `.claude/hillclimb/<flow-name>/` is a reasonable default location, and the directory can go wherever fits the repo. What is inside it is fixed: the report generator reads the tree directly, so file names and field names are an exact contract. She moves the folder to `experiments/` and leaves `_state.json`, `results.jsonl`, `summary.json` and fields such as `train_ids` spelled exactly as specified.